**The `completed` result of a workflow run**

In Claude Managed Agents (beta), a workflow run executes an agent-written program whose agents work in session threads. Its `workflow_run.status_ended` event can carry this `result`:

```json
{"type": "completed"}
```

The value means the workflow finished running. It doesn't say whether the work passed. A run can end `completed` even though work on its threads failed or a thread couldn't be created. To find failed work, read the events of each of the run's threads.